**How can I find out whether Claude Sonnet 5.5 rejects mismatched thinking or silently accepts it?**

Force a failure of the prefix check, the Claude API's test that `system`, `tools`, and earlier messages are unchanged since a thinking block was produced. The test suits models where either a 400 error or no error is possible: Claude Fable 5.1, Claude Opus 5.5, Claude Sonnet 5.5, and Claude Haiku 5.5.

1. Pick a conversation containing a thinking block from the model you're testing.
2. Edit its `system` prompt, or add one, so the block fails the check.
3. Send it to that same model with the beta header `thinking-binding-controls-2026-08-01`, leaving `prefix_mismatch_behavior` unset.

The response shows which case that one request got.